Hannah, a graduate student, has an Anthropic API key and one research paper on her laptop. Before writing any application code, she wants to push that paper to the Claude API from her terminal.

A single curl call to the Upload File endpoint does it. Going directly to the Claude API, the URL is `https://api.anthropic.com/v1/files`, and the key travels as a bearer token:

```bash
curl https://api.anthropic.com/v1/files \
    -H 'Content-Type: multipart/form-data' \
    -H 'anthropic-version: 2026-10-21' \
    -H "Authorization: Bearer $ANTHROPIC_API_KEY" \
    -F 'file=@/path/to/file'
```

She exports her key as `ANTHROPIC_API_KEY`, replaces `/path/to/file` with the paper's path, and runs the command. A successful call returns metadata describing the stored file.